Minority rules, arguable issue-spots and unfamiliar jurisdictions are places where a study skill may lack confidence in its own call. In the claude-for-legal law-student plugin from Anthropic, a skill in that position says so in the text, and the student is expected to decide for themselves and look the point up. This is a weaker standing than a `[VERIFY: claim — check source]` statement, which is offered as likely correct. The marker for the not-confident case is `[UNCERTAIN: specific reason]`.